**A guide mentions a feature, but does Amazon Bedrock have it?**

Most Claude Managed Agents guides describe the Claude API, so a feature that they cover may be absent from the beta on Amazon Bedrock. An application that expects to be notified by webhook, or an agent set up to use a faster mode, is affected by this. Compare your plan with the differences before building on Amazon Bedrock. Among the unavailable features are webhook notifications, session outcomes, fast mode and Dreams.